# Decision guide: choosing a Zoom report scope

This guide starts from the report an integration needs and leads to the granular OAuth scope that the Zoom plugin for Claude lists for it. The plugin is partner-built, lives in anthropics/knowledge-work-plugins, and keeps the mapping in `granular-scopes.md`. Append `:admin` or `:master` to every scope named below.

**If the subject is billing,** decide between two endpoints. General billing reports call for `report:read:billing`. Billing invoice reports have their own scope, `report:read:billing_invoice`.

**If the subject is hosts or sign-ins,** pick `report:read:list_users` for the active or inactive host reports and `report:read:user_activities` for the sign in / sign out activity report.

**If the endpoint is "Get meeting reports",** choose `report:read:user`. The similar-sounding "Get meeting detail reports" is the one that takes `report:read:meeting`.

**If the subject is a webinar,** select by content:

- Details need `report:read:webinar`.
- Participants need `report:read:list_webinar_participants`.
- Polls need `report:read:list_webinar_polls`.
- Q&A needs `report:read:webinar_qna`.
- The survey report needs `report:read:webinar_survey`.

**If the question is about past or future events,** use `report:read:list_history_meetings` for the history meeting and webinar list, and `report:read:upcoming_meetings_webinars` for upcoming events reports.

**If none of those fit,** check three further reports: telephone (`report:read:telephone`), operation logs (`report:read:operation_logs`) and remote support (`report:read:remote_support`).

As an illustration, a dashboard that shows invoices, host activity status and webinar participants would map to these scopes in `:admin` form:

```
report:read:billing_invoice:admin
report:read:list_users:admin
report:read:list_webinar_participants:admin
```